**An error names one variable, but the fix is a script**

A developer upgrading a landscaping firm's crew-scheduling agent on Docker Compose is stopped by this line:

```
required variable CMA_PG_USER is missing a value
```

A colleague suggests copying a username into `.env` and moving on.

For self-hosted Claude Managed Agents, the error means that the database and volume names haven't been recorded in `.env`. The `keep-names.sh` script records them, so the fix is to run `keep-names.sh` again.

The colleague's shortcut can hide the existing data. With only `CMA_PG_USER` set, or with a wrong volume name, the stack starts with an empty database. During an upgrade, don't add `CMA_PG_USER` or any other names by hand. The single exception is when the error printed by `keep-names.sh` itself asks for them.